Volunteers at a food bank scan donations quickly, and each scan becomes a note to a sorting agent. The developer built a local waiting line that holds every note until the agent has answered the previous one.

Claude Managed Agents makes most of that waiting line unnecessary. A client can send events to a session (one run of an agent) while it is `running` or `idle`. They queue and are processed in order, so the next scan can go out without waiting for a response.

Two states are exceptions and accept only settle events, which settle something already pending:

- A session waiting on the client (`stop_reason: requires_action`). A `user.message` returns a 400 there unless the session has async tools.
- A session paused at its budget (`budget_reached`). Changing or removing the budget resumes it.

The app should hold scans only in those two states.